The `openid` scope decides whether a token refresh returns an ID token in signing in with Claude, a Beta Service whose endpoints, parameters, and behavior can change. If the refresh's scopes include `openid`, the response carries an ID token; otherwise it carries none. This signed JWT keeps the same `sub`, the stable identifier for the person's Claude account within your app. It leaves out `nonce`, `auth_time`, `email_verified`, and `amr`. Because `nonce` is among the missing claims, your app must skip the `nonce` check on this token.